Legal teams looking for contract review tooling to use with Claude can find an entry aimed at them among the Claude marketplace's plugins. The entry is summarised as "Structured contract review tools for legal teams", and it belongs to Definely. To connect it, a user follows the "Add to Claude" link on the Definely listing, which opens in a new tab.